A developer building a recipe-import app in TypeScript wants Claude to turn pasted blog posts into predictable JSON. She already has the shape written as plain JSON Schema and doesn't want to install Zod just to describe it again.

Structured outputs on the Claude API make the response conform to a schema sent with the request. The Claude TypeScript SDK's `jsonSchemaOutputFormat()` helper accepts a plain JSON schema with no Zod installation. She imports it from `@anthropic-ai/sdk/helpers/json-schema` and passes its result to `client.messages.parse()` as `output_config.format`:

```typescript
import { jsonSchemaOutputFormat } from "@anthropic-ai/sdk/helpers/json-schema";

const client = new Anthropic();

const response = await client.messages.parse({
  model: "claude-opus-5-6",
  max_tokens: 1024,
  messages: [{ role: "user", content: "Extract the recipe: Lemon risotto, no meat or fish." }],
  output_config: {
    format: jsonSchemaOutputFormat({
      type: "object",
      properties: {
        title: { type: "string" },
        vegetarian: { type: "boolean" }
      },
      required: ["title", "vegetarian"],
      additionalProperties: false
    } as const)
  }
});

console.log(response.parsed_output);
```

Every object in the schema needs `additionalProperties` set to `false`.